**Since I run the sandboxes on my own servers, a Claude Managed Agents transcript disappears when the work finishes, doesn't it?**

Don't count on that. A session in Claude Managed Agents (beta) is a stateful resource, and its transcript persists until you delete it. If you want a transcript gone, deletion is a step that you take yourself.

Self-hosting also doesn't make the feature eligible for Zero Data Retention (ZDR) across the board. Managed Agents is not ZDR-eligible, and it has a single exception: self-hosted Managed Agents under Legacy ZDR. Both parts of that condition matter, so a self-hosted deployment that isn't under Legacy ZDR falls under the general rule and is not eligible.